`budget_tokens`, the manual extended thinking setting used with Claude Haiku 4.5, returns a 400 on Claude Haiku 5.5. Two other request features fail the same way on the newer model: an assistant prefill (supplying the start of the assistant's reply in the request) and sampling parameters set to non-default values. The sampling rule is stricter on API version `2026-10-21`, where Claude Haiku 5.5 rejects any value for a sampling parameter, default values included.